**I'm new to Claude Code mods. If my hook throws an error, does it crash the whole session?**

The session keeps going. A hook counts as failed when it throws, times out, or returns a result of the wrong shape. For a hook with no `.catch` error handler, the outcome depends on whether it had called `next`, the function that passes the event to the next handler.

If the failure came before `next` was called, Claude Code skips your hook and the next handler runs in its place. If it came after `next` resolved, that result stands and nothing is run a second time.

One consequence matters for guards: a blocking hook without `.catch` that fails early gets skipped, so it blocks nothing.